A look back over the last 12 to 24 months is the basis for the annual or semi-annual household review that Claude can prepare for a financial advisor. Such a review sets out goals then versus now, changes in the household's finances and life, decisions that were taken and commitments that were made. The skill that assembles it is household-review-pack, from the Zocks Advisor Intelligence plugin, and it requires the Zocks MCP connection.